Each `agent.message` event in a Claude Managed Agents session (beta) is buffered. The session emits it only once the model request that produced it has completed, so the response text in it reaches the application after generation and not during it. An application that wants to render text while the model is still generating uses a separate capability, previewing responses with event deltas.